After wandering across the simulated living room to admire a lighting effect, Hana leaves her meditation app's window somewhere behind her. She asks Claude to turn around and test the login form, and the view stays where it is.

This is a limit of the iOS Simulator pane in Claude Code Desktop, which is in public beta on macOS and needs Claude Desktop v18.35363.0 or later for visionOS apps. On an Apple Vision Pro simulator, Claude can tap and type in the app, but looking around and moving through the room are beyond its control.

Hana has to bring the window into view herself. She clicks arrows on the **Look** or **Move** pad next to the simulator's screen until she sees the app again. With the window visible, she asks Claude to check the login form.